**Sending 80 IDs through `ids[]`. Default page size is 20, so add `limit` or follow the cursor?**

Do neither. On the Claude Files API list endpoint, a request that uses `ids[]` can't also include `limit` or `page`. The lookup doesn't need them: its response is always one page, and `next_page`, the cursor that normally points to further results, is `null`. Your 80 IDs fit within the 100 that one request accepts.

If a shared listing helper adds `limit` or `page` to every call, make it drop both for `ids[]` lookups. A result with fewer than 80 files doesn't mean another page exists. It means some IDs didn't resolve to files in your workspace and were left out of `data` without an error.